**Questions and answers: access and review in the Claude Enterprise security center**

*When did the security center arrive, and at what stage?*
Anthropic made it available on November 5, 2026, as a beta release.

*Which account type is it for, and where is it found?*
It is offered for Claude Enterprise, where it appears as a new page in Organization settings. The page compares the organization's Claude security settings with Anthropic's recommendations.

*Who can open the page?*
Anthropic names two roles: Owners and the Primary Owner of the organization.

*Can more than one person take part in a review?*
Yes. Owners and the Primary Owner can go through a review jointly.

*What do attestations do?*
Attestations are the records that reviewers make as they work. With them, the reviewers write down the state of each control, meaning each security setting on the page, and they accept risks. Both activities happen in one place.

*Can the results be read without opening the page?*
They can, under one condition. An organization that has the Compliance API is able to read the security center's results through that API.

*Does the API return something different from the page?*
No. Anthropic says that organizations with the Compliance API read the same results through it.